**`ProgressNotification` (MCP specification 2026-07-28)**

`ProgressNotification` is an out-of-band notification in the Model Context Protocol (MCP) specification, version 2026-07-28. It informs the receiver of a progress update for a long-running request. The `method` value is `notifications/progress`, `jsonrpc` is `"2.0"`, and `params` is required, with the type `ProgressNotificationParams`.

```ts
interface ProgressNotification {
  jsonrpc: "2.0";
  method: "notifications/progress";
  params: ProgressNotificationParams;
}
```